**How to divide a first MCP tunnel deployment among your teams**

Deploying an MCP (Model Context Protocol) tunnel for Claude Enterprise touches several specialties. These steps assign each part to an owner.

1. **Confirm access.** If your organization doesn't have MCP tunnels, ask your Anthropic account team. Access from the research preview doesn't carry over.

2. **Name the deployment owner.** If the tunnel will live on Kubernetes, your cluster team deploys it with Helm. If it will live on a Linux host, whoever runs that host deploys it with Docker Compose.

3. **Give the network team the network requirements.** They consist of hostnames, ports, and forward proxy settings. Your organization's IP allowlist also applies to connect tokens, so an install that uses a connect token needs an allowlist entry.

4. **Give the certificate owner the certificate requirements.** There are rules for two things: your certificate authority (CA) and the server certificate. A review that looks at only one of them is incomplete.

5. **Leave configuration with the deployment owner.** Tunnel configuration means proxy settings and Helm chart values. By default, Helm commands use `values.yaml` and the name `mcp-tunnel`, and Docker Compose commands run in the install's deployment directory.

6. **Verify the release before installing.** Anthropic's release workflow signs the chart and images, but Helm, Argo CD, and Docker don't check those signatures, so someone on your side must.

7. **Finish with the test tool call.** The Helm setup and the Docker Compose setup both include one, so count the deployment as done only after it has been run.